`async_tools`, `title`, `resources`, `vault_ids`, `budget`, `metadata` and `initial_events` are the fields that a CreateSession request in Claude Managed Agents (beta) can include on top of the required `agent` and `environment_id`. `async_tools` is written as `{"type": "enabled"}`. This body uses three of them:

```json
{
  "agent": "agent_abc123",
  "environment_id": "env_abc123",
  "async_tools": { "type": "enabled" },
  "title": "Auth review",
  "initial_events": [
    { "type": "user.message", "content": [{ "type": "text", "text": "Review the auth module." }] }
  ]
}
```